For people using Claude Code over SSH, version 2.1.72 (March 10, 2026) offered a way to save text without involving the clipboard at all. The focused selection could be sent straight to a file instead. This option lived inside the `/copy` command, where it was triggered by pressing the `w` key.